An oncology research nurse wants to see finished late-stage studies of a cancer drug, but her searches keep returning only studies that are still enrolling patients.

She is working with the clinical-trial-protocol-skill from Anthropic's anthropics/healthcare repository, which uses the `search_clinical_trials` tool of the clinical trials MCP server. The tool's parameters are:

- `condition`: disease or condition, such as "pancreatic cancer"
- `intervention`: drug, device or treatment, such as "pembrolizumab"
- `sponsor`: sponsor or collaborator name
- `location`: city, state or country
- `status`: "recruiting" (the default), "active", "completed" or "all"
- `phase`: "1", "2", "3", "4" or "early_phase1"
- `max_results`: default 25, maximum 100

The default `status` explains her results. A search with `status` set to "completed" and `phase` set to "3" targets the studies she wants, and `max_results` can be raised to 100 for a longer list.